Session transcripts that remain stored until the customer deletes them are a property of the stateful sessions in Claude Managed Agents, served at `/v1/agents`, `/v1/sessions` and `/v1/environments`. The product and every sub-feature fall outside HIPAA readiness and zero data retention (ZDR), with one exception: self-hosting under Legacy ZDR. A further limit applies when Anthropic Human Review is off or the organization uses the beta EFS ZDR (Enterprise Frontier Safeguards), because Anthropic's service then runs sessions in only some workspaces.